**Will a segment that Claude builds from my Common Room prospect list update itself as companies change?**

It depends on how the segment is made. Under the prospect skill in the Common Room plugin, Claude first asks whether to use an existing segment or create one. If your criteria map to Common Room filters, Claude is told to offer a segment built from those filters with `commonroom_create_segment`. That kind stays current as companies start or stop matching.

If the criteria don't map to filters, the skill has Claude create a segment with no filter and add the saved records with `commonroom_update_object`, up to 100 per call. Either way, nothing is segmented without the seller's approval.